**Getting "Access blocked" with `admin_policy_enforced` when opening the Claude Console for Claude Models on Google Cloud (Anthropic managed). Fix?**

Your Google Workspace or Cloud Identity administrator has to allow the Claude Console app in the Google Admin console, under **Security > Access and data control > API controls**. The "Access blocked" page is what Google shows a blocked person, with an error code such as `admin_policy_enforced` or `access_not_configured`. Read the page closely, since it can carry a message from your administrator or a way to request access. Once the administrator has made the change, it can take up to 24 hours to take effect, so the block may persist for a while.